With nobody present to review it, a Claude Managed Agents tool call that paused for a decision should be denied. Go code gets this behavior by assuming refusal and upgrading to permission only when a developer-written `approve` function returns true, whether after asking a person or applying a rule. The two values that the Anthropic Go SDK's beta API offers for a confirmation's `Result` end in `ResultDeny` and `ResultAllow`.

```go
// You write this; return false when unattended.
func approve(e anthropic.BetaManagedAgentsStreamSessionEventsUnion) bool {
    return false
}

// inside the event loop
result := anthropic.BetaManagedAgentsUserToolConfirmationEventParamsResultDeny
if approve(current) {
    result = anthropic.BetaManagedAgentsUserToolConfirmationEventParamsResultAllow
}
```